A delivery lead at an online retailer keeps a tally of work her team has had to redo. Several entries trace back to an AI assistant that could read the code but knew nothing about the open tickets, the state of the automated builds, or what had already been released. She asks whether any tool gives agents that wider picture.

GitLab's Claude Marketplace listing says GitLab Orbit does. By the listing's account, Orbit maps four things: a team's code, its work items, its pipelines and its deployments. Work items correspond to her tickets, pipelines to her automated builds, and deployments to her releases. The listing's reasoning is that with this map, agents "act on real lifecycle context instead of guesswork," and it says the result is less rework, which is the number she has been tracking.